**Which latency experiments to fund first**

Suppose a Claude API project can afford only part of its planned speed experiments once the final re-run is reserved. Measurements from single requests, logs and counts come first, led by caching. Next is a quick pass over the model, effort and thinking configurations, then a first full eval pass for survivors, then their further passes. Individual changes tested on the eval follow, ranked by expected saving, and sets of changes enabled together come last. Work halts when funds end. This sequence is the spending order of a measured latency search.